**Agentic search on Claude Opus 4.8 at `medium`: barely any searches happen. Ideas?**

Try `high` or `xhigh`. Raising the effort parameter increases how much Claude Opus 4.8 uses tools, particularly in knowledge work, and those two levels show substantially more tool usage in agentic search and in coding.

Then look at your prompt. Claude Opus 4.8 tends to favor reasoning over tool calls, so if it passes over your web search tools, describe clearly why it should use them and how. For a market research assistant, that could mean explaining which kinds of questions call for a search and what to look for. Keep in mind that higher effort trades more token spend for the added capability.